A DevOps contractor's provisioning script requests an EC2 instance and then loops until the machine finishes booting. Boot takes a couple of minutes, and Claude Code sessions keep failing to start even though the instances eventually come up.

The script is a `spawn-runner` hook in Claude Code self-hosted environments (public beta on Team and Enterprise plans). The orchestrator, the subcommand that polls Anthropic for spawn requests, runs `${hooks-dir}/spawn-runner` once per request. The hook must return within `--hook-timeout`, which is 60 seconds by default, and a hook still running when that time ends counts as a retryable failure.

The fix is to remove the wait loop. The hook must submit its work asynchronously, without waiting for the runner to boot. It sends the request to the platform and exits with status 0 once the workload is submitted.